**If a sub-agent's output has its closing tag, I can treat the extraction as complete, right?**

No. The sample output of the Claude Cookbook recipe "Using Haiku as a sub-agent" includes a counterexample. In that recipe, each Claude Haiku 5.5 extraction from Apple's quarterly statements is displayed inside an `<info>` tag labeled with its quarter. The Q3 FY2023 report finishes with a prose Summary that stops partway through a sentence, and the closing tag comes immediately afterward:

```text
Gross margin expanded to 44.5% from 43.3% in the prior-year quarter. The nine-month year</info>
```

The block is closed, but the text after "The nine-month year" is missing. A long sub-agent extraction can come back incomplete, so read how the text inside the tag ends before relying on it.